Claude authored about 80% of the code merged into Anthropic's codebase, according to Anthropic Deputy CISO Jason Clinton's article of July 21, 2026. Clinton described Claude as having moved from coding assistant to primary creator and reviewer. He also reported that more than half of all code was being merged by Anthropic's internal version of Claude Tag, while human engineers concentrated on directing, setting intent and owning final approval.